An engineer at a theater company assumes that the installer will complain if the address connecting Claude to the box-office tools contains a typo. With a Claude Enterprise MCP tunnel it won't: the stack's setup component has no way to detect a wrong tunnel domain.

A human comparison fills the gap. The values to check sit in `values.yaml` for a Helm install:

```yaml
tunnel:
  id: tnl_01...
  domain: abc123.tunnel.anthropic.com
```

With Docker Compose, the tunnel ID and domain are in `.env` instead. The engineer asks an Owner (Owner or Primary Owner) to open the tunnel's page in claude.ai, under **Organization settings > Tunnels**, and compare both values with what is written there. The **Tunnel ID** begins with `tnl_`, and the **Domain** resembles `abc123.tunnel.anthropic.com`. This check is one of the steps in preparing the install.